`ant beta:deployments`, `client.beta.deployments` and `client.beta.deployment_runs` are the CLI and SDK entry points for deployments, which Claude Managed Agents uses for scheduled agents. Because deployments are newer than the rest of Managed Agents, an installed `ant` CLI or SDK may lack them. Each tool has a check:

```sh
ant beta:deployments --help
```

```python
hasattr(client.beta, "deployments")
```

If they are missing, the fallback is raw HTTP against `POST /v1/deployments` with the `managed-agents-2026-04-01` beta header.